**Which parts of the assistant-ui × Claude Managed Agents quickstart weren't written for the quickstart?**

Four directories and one file are third-party code: `components/assistant-ui/`, `components/ui/`, `components/icons/`, `hooks/` and `lib/utils.ts`. The quickstart lives at `managed-agents/assistant-ui` in the GitHub repository anthropics/claude-quickstarts, and its `components/NOTICE.md` identifies those paths as the assistant-ui copy-in components, meaning files that the assistant-ui command adds directly to an app's tree. In this quickstart, a spreadsheet analyst in a chat window, assistant-ui supplies the whole frontend (the composer, the thread, the sidebar and the tool cards), while one Managed Agent session per conversation serves as the backend.